**Who at the customer's company gets emailed on an unlink, and can I rely on it arriving?**

The recipients are the members with the Admin or Billing role in the customer's Claude organization, but only for some routes. In Linked billing (Claude Platform OAuth, in beta), Anthropic emails them when your back end does the unlinking, whether through `auth.claude.com` or through the Claude API. An unlink performed in the Claude Console triggers no such email.

You can't depend on the message even for back-end unlinks, because Anthropic guarantees neither that it's sent nor that it's delivered. Make your own notice to the customer a part of every unlink, whichever route you use.